A single verdict is the outcome of the final stage in the Harness Loop plugin by Thinh Le. Reaching it involves reading each seam from both of its sides and running the checks that belong to the project. The step applies after review and also slice by slice as slices land. Stage 5 is handled by the skill `harness-verify`.